# Questions developers ask before federating AWS workloads with the Claude API

Workload Identity Federation (WIF) authenticates an AWS workload to the Claude API by exchanging a signed OIDC identity token. These answers cover where the token comes from and how it reaches the Anthropic SDK.

**Which audience do I request from AWS STS?**
Use `https://api.anthropic.com` when calling `GetWebIdentityToken`, then hand the result to the SDK's federation credentials.

**Must my code fetch a new STS token on a timer?**
Where the SDK option takes a token provider, the SDK itself calls STS again each time it refreshes.

**What is that option called in my language?**

| SDK | Identity token option |
|---|---|
| C# | `IdentityTokenProvider` |
| Go | `option.WithFederationTokenProvider()` |
| Java | `IdentityTokenConfig` |
| PHP | `identityProvider` |
| Python | `identity_token_provider` |
| Rust | `.identity_token()` |
| TypeScript | `identityTokenProvider` |

**My service runs on EKS. Is the STS call still necessary?**
No. Kubernetes can project an OIDC-compatible service-account token into the pod, and the SDK can read it from a file path, by the same mechanism as WIF with Kubernetes. That route saves two AWS configuration steps compared with STS. It has limits: it works only inside a pod, the cluster must have an IAM OIDC provider enabled, and you need `kubectl` access to the cluster.

**The exchange failed and the message says only `Authentication failed`. Where is the reason?**
The `401` `authentication_error` response is opaque. The deny reason appears on the authentication history page of the Claude Console, at `https://platform.claude.com/keys/workload-identity?tab=history`.